Why does Claude Code sometimes ask before deleting a worktree when you exit, and sometimes not? It asks if `git status` isn't clean, if new commits exist, or if you named the session using `-n` or `/rename`. The case where Claude Code can remove the worktree itself is narrower: the session is unnamed, Claude Code made the worktree with git, the working tree is clean, and nothing new has been committed.